**Argument handling advice in the command-development skill**

The plugin-dev plugin's command-development skill gives four pieces of advice on argument handling in Claude Code slash commands: check for required arguments in the prompt, suggest defaults when arguments are missing, explain the expected argument format, and consider missing or invalid arguments. Its example branches on `$1`, the first argument:

```markdown
---
argument-hint: [pr-number]
---

$IF($1,
Review PR #$1,
Please provide a PR number. Usage: /review-pr [number]
)
```

The example reviews the PR when a number is given and otherwise shows a usage message.